**Q: I'm writing an error handler that switches only on Zoom's numeric `code` field. Each code maps to exactly one problem, right?**

Not according to the table of Zoom error codes in the partner-built Zoom plugin's common-errors reference (Anthropic's `knowledge-work-plugins` repository), where the same code appears under different HTTP statuses. Code `300` with HTTP 400 means an invalid request, caused by bad JSON or a validation error, but code `300` with HTTP 404 means meeting not found. Code `200` with HTTP 401 means invalid credentials, while code `200` with HTTP 429 means the rate limit was exceeded. A handler for the Zoom REST API that reads only `code` cannot tell these cases apart, so read the HTTP status together with it.